"Open in Claude" is the banner button for continuing work on a standalone Claude Design project that's read-only because it moved to Claude, the most likely reason for that state. If Claude says "This artifact is private," click "Request access," or ask an admin in the organization when that button is missing. If the banner names someone, ask that person to share the artifact. A read-only project with no banner may mean view-only access or an individual plan that has ended. With an ended plan, the user can still move, download, or delete their own projects.